**Testing that ordinary requests pass a tagged guardrail**

Claude Code can place text of its own, system reminders for instance, inside `user` messages. When the Claude apps gateway tags those messages for an Amazon Bedrock guardrail, that added text can be tagged along with the developer's words. Send everyday requests through a test gateway and confirm that none are blocked before rolling out `input_tagging`, the `guardrail` key in `gateway.yaml` that gateway servers support from Claude Code v2.1.316.